A postdoc in ecology has a regression table and three figures that Claude produced during an afternoon of analysis with Claude Science, the set of scientific research tools that can be turned on in Claude. Her manuscript is due Friday, and she is tempted to paste the numbers straight in because they look plausible.

She should check them first. Claude can make mistakes when working with Claude Science, so its results need checking before anyone relies on them in research, publication, or decisions. Claude Science gives her several ways to do this. She can ask Claude how a number or figure was made, look at the code that produced a result, or download the analysis as a Jupyter notebook and explore it in her own tools. Because Claude has run code, she can also run the Reviewer from the chat's activity panel, which has Claude check its own work.